The QuickDesign skill's file `first-frame-not-camera-motion.md` (anthropics/claude-plugins-community) lists camera-motion phrasings to avoid in segment prompts for Seedance R2V, the reference-to-video mode of Seedance 2.0. The list includes "The camera slowly zooms in toward her face throughout the shot", "Slow push-in motion" and "The camera pulls back gradually". It also includes "Static camera holding the position steady", so even an instruction to keep the camera still counts as camera direction to leave out.